**Running an MCP server on your own machine with the Claude Agent SDK**

Some Model Context Protocol (MCP) servers, such as the filesystem server started with `npx @modelcontextprotocol/server-filesystem`, run next to your agent on the same computer. The server is a local process, and the two sides talk by writing to and reading from stdin and stdout. In the Claude Agent SDK this arrangement is called the stdio transport, and it is the one to use for same-machine servers. Cloud-hosted servers use HTTP or SSE instead.